**An allow entry way up in our organization's Claude Tag Bundle lists only `/reports/` paths. Can it really cause refusals down in a channel?**

It can. In an Anthropic-hosted environment, when no domain entry or Bundle credential matches a request, Agent Proxy refuses it if some allow entry limits that host to certain methods or paths. The entry's precedence level is irrelevant. Entries for `*`, and entries limited only by port, don't trigger this.

Watch the defaults too. An allow entry added without `methods` covers `GET`, `HEAD` and `OPTIONS`, so a `POST` that only the environment permitted gets refused unless another allow entry or a credential matches it. Through the Claude Tag API (beta, Claude Enterprise only), `null` matches every method:

```json
{"match": {"hosts": ["api.example.com"], "methods": null}, "action": {"type": "allow"}}
```